**Stopping hooks from an Agent SDK application**

An Agent SDK application can shut off user, project, local and plugin hooks, plus hooks supplied in the SDK's `settings` option, while its own SDK hook callbacks stay active. It does so by setting `disableAllHooks` to `true` in the `managedSettings` option, on Claude Code v2.1.309 or later. Hooks managed by an administrator and hooks from force-enabled plugins are unaffected. The key may also do nothing at all: if an administrator has deployed managed settings on the machine and has not allowed an embedding host to add policy, Claude Code disregards it.